Every failure in a chess tutoring app for iPhone shows the same "Something went wrong" alert, whether the credential was rejected or the request was malformed. The developer wants to tell these apart.

Claude for Foundation Models, the beta Swift package that puts Claude behind Apple's Foundation Models framework on the OS 27 betas, reports an authentication failure as `ClaudeError.missingCredential`. An app using App Attest, Apple's service for proving a build is genuine, gets `ClaudeError.attestationFailed` instead. Other API errors, an invalid request or a permission error for example, come in a type the package doesn't make public, so a general `catch` placed last handles them:

```swift
do {
  let response = try await session.respond(to: prompt)
  print(response.content)
} catch ClaudeError.missingCredential {
  // Prompt for a Developer API key.
} catch let error as LanguageModelError {
  // Rate limits, timeouts, and other framework-shaped errors.
} catch {
  print(error.localizedDescription)
}
```

For those API errors, `localizedDescription` carries the API's message. Remaining `ClaudeError` cases and transport errors land there too.